A finance analyst is closing the quarter and wants the final, signed copy of a consulting agreement to file alongside the invoices. The legal process for that agreement finished weeks ago, and she doesn't want to chase a lawyer for an attachment.

Her company runs its legal workflows in Chamelio, a platform for in-house legal teams. The Chamelio connector lets Claude get download links for signed documents from completed workflows. The condition matters: the links are for workflows that have been completed, which fits her case because the agreement is done. She asks Claude for the signed consulting agreement, and Claude can return a link for downloading it. The connector's tool list includes `get_signed_documents` and `download_file`, and every tool runs as the signed-in Chamelio user, so she is acting under her own account.